**`APIStatusError#type` and `stop_details` in the Ruby SDK**

`APIStatusError`, an error class in the Anthropic Ruby SDK, gained a `.type` field in version 1.26.0 (2026-03-31), meant for uniform error identification. One day later, version 1.27.0 (2026-04-01) added `stop_details`, a structured field, to message responses. In the beta types, version 2.25.0 (2026-12-22) made `stop_details` a union, so code should check its type before reading a refusal's fields.